**Q: Which `ant apply` command goes on pull requests, and which on merge?**

For a repository of your own with Claude Managed Agents files in `agents/` and `environments/`, use two triggers with Anthropic's `ant` CLI:

```sh
# on pull requests
ant apply --dry-run agents environments

# only on push to the default branch
ant apply --yes agents environments
```

The dry run prints the plan and changes nothing. Without a terminal, `ant apply` applies only when `--yes` is passed, and on the default branch the merge is the approval behind that flag. After the apply, commit `claude-lock.json`, the file that records each resource's ID, so that the next run updates the same resources instead of creating duplicates.